A news archive tags articles with `claude-fable-5-2`. Live tagging works well, and each request names a backup model in case the first one declines. To process years of old articles overnight, the developer plans to copy the same request parameters into a job for the Claude Batches API.

One field can't come along. The backup model is set by the server-side `fallbacks` parameter, a beta feature that re-runs a refused request on another model inside the same call, and the Batches API rejects that parameter. These lines are valid in the TypeScript SDK's `client.beta.messages.create` call for live tagging:

```typescript
betas: ["server-side-fallback-2026-07-01"],
fallbacks: [{ model: "claude-opus-4-8" }],
```

For the overnight batch, the developer removes `fallbacks` from each request. Fallbacks are opt-in, so a request refused without them simply stops; `stop_reason: "refusal"` identifies a refused article.